Chaining `WithOptions` ahead of a call in the Anthropic C# SDK applies temporary settings to that Claude API request. Below, `BaseUrl` and `Timeout` are replaced for one `Messages.Create` call, where `parameters` is a `MessageCreateParams`:

```csharp
var message = await client
    .WithOptions(options =>
        options with
        {
            BaseUrl = "https://example.com",
            Timeout = TimeSpan.FromSeconds(42),
        }
    )
    .Messages.Create(parameters);
```

The original `client`, or the original service if the method was called on one, keeps the configuration it had before.